Diego handles onboarding for a translation service and has four new customers who want to pay for their own Claude usage inside the product. One uses Claude through Bedrock, one has a Claude Team plan, one has a Claude Console organization paid through the Azure marketplace, and one has a Console organization that buys credits from Anthropic.

The feature in question is linked billing (beta), where a customer links its Console organization to a platform and Anthropic bills it. It works only for Console organizations billed directly by Anthropic, so only the fourth customer qualifies. Customers who get Claude through a cloud provider such as Bedrock, Vertex AI, or Foundry can't link. Claude subscription plans (Pro, Max, Ultra, Team, and Enterprise) can't be linked. Console organizations paying through the AWS, Google Cloud, or Azure marketplace are also excluded.